**Choosing a transport for an MCP widget server**

A widget app that only runs locally, reading local files or driving a desktop app, uses `StdioServerTransport` and is packaged through the `build-mcpb` skill. The HTTP version listens on port 3000 unless `process.env.PORT` is set. It creates a transport per incoming request with `sessionIdGenerator: undefined` and shuts that transport when the response closes. The `build-mcp-app` skill in the `mcp-server-dev` plugin scaffolds this as an Express `POST /mcp` route built on `StreamableHTTPServerTransport`:

```typescript
const app = express();
app.use(express.json());
app.post("/mcp", async (req, res) => {
  const transport = new StreamableHTTPServerTransport({ sessionIdGenerator: undefined });
  res.on("close", () => transport.close());
  await server.connect(transport);
  await transport.handleRequest(req, res, req.body);
});
app.listen(process.env.PORT ?? 3000);
```